**Can I get the server's log lines from self-hosted Claude Managed Agents into the OpenTelemetry collector we already run?**

Yes. Set this environment variable for the server:

```
OTEL_LOGS_EXPORTER=otlp
```

With that value, the server sends its log lines to your OpenTelemetry collector. Those lines can identify people, so consider who can read the collector's data before you turn the export on.

The export is an addition. The self-hosted Claude Managed Agents server writes its log to standard error either way, and if it runs under Docker, Kubernetes, or a service manager, that system collects the log from standard error.